**Q: Coding agent on Claude Haiku 4.5, already using the Haiku-specific advisor prompt. Is adding a brevity request still worthwhile?**

Yes. With the advisor tool (beta on the Messages API, type `advisor_20260301`), the strongest cost-versus-quality tradeoff comes from pairing a brevity line with timing guidance, meaning system prompt text on when the executor should consult the advisor. That guidance can come from Anthropic's suggested coding-task system prompt or from the alternative Haiku block you swapped in. Add this to the user message:

```text
(Advisor: please keep your guidance under 80 words. I need a focused starting point, not a comprehensive plan.)
```

In Anthropic's testing, this line made the executor consult the advisor more often, but each consult was shorter and total cost was still lower.